**What is the Griffin31 plugin in the Claude marketplace actually for?**

Griffin31 is a plugin listed in the Claude marketplace for working a Griffin31 account. Its listing describes four parts of the job. You pick where to start, plan what to fix, carry out the remediation in the Microsoft portals, and track the work in Griffin31 cases. The changes themselves are therefore made on the Microsoft side, while the record of the work is kept in Griffin31. The marketplace page has an "Add to Claude" link for adding the plugin.